**How to generate search keywords with claude-2.1 in Python**

These steps reproduce the keyword stage of the Claude Cookbook's Pinecone RAG (retrieval-augmented generation) recipe, published February 18, 2024. The recipe was written for the older claude-2.1 model, and the call and prompt format below belong to that setup.

**Step 1: create the client and a helper.** The Anthropic Python SDK client takes your API key. The helper sends one prompt string to `client.completions.create`, sets `max_tokens_to_sample` to 1024 and returns the text in `completion.completion`.

```python
import anthropic

client = anthropic.Anthropic(api_key=ANTHROPIC_API_KEY)

def get_completion(prompt):
    completion = client.completions.create(
        model="claude-2.1",
        prompt=prompt,
        max_tokens_to_sample=1024,
    )
    return completion.completion
```

**Step 2: write the prompt.** Each prompt in this recipe is a single string that opens with `\n\nHuman:` and includes a closing `\n\nAssistant:` turn. The keyword prompt requests 5 very diverse keywords suited to searching Amazon products. It specifies JSON with a single property, "keywords", holding a list of strings, and adds "Only output valid JSON."

```python
def create_keyword_prompt(question):
    return f"""\n\nHuman: Given a question, generate a list of 5 very diverse search keywords that can be used to search for products on Amazon.
The question is: {question}
Output your keywords as a JSON that has one property "keywords" that is a list of strings. Only output valid JSON.\n\nAssistant:{{"""
```

**Step 3: restore the opening brace.** The doubled `{{` in the f-string yields one literal `{` after `Assistant:`, placed there so that claude-2.1 continues a JSON object that has already begun. That brace belongs to the prompt, so the code prepends it to the completion.

```python
keyword_json = "{" + get_completion(create_keyword_prompt(USER_QUESTION))
print(keyword_json)
```

`USER_QUESTION` holds the shopper's question as a string.